**Q: My understanding is that new examples in anthropics/claude-code-playground don't get written in the public GitHub repo at all. Is that accurate, and who writes them?**

That is accurate. According to the CONTRIBUTING.md of anthropics/claude-code-playground, new entries are added by Anthropic staff only, and they are added in a private source repository rather than in the public one. Staff prepare an entry and open its pull request in that private repository. The content reaches the public repository later, through a manual publishing step in which a maintainer exports from a clean checkout of the private `main`, reviews the full diff, and commits and pushes by hand.